About $3, paid once, was the ingestion cost reported for 9 codebases in the Claude Cookbook's contextual retrieval guide (September 13, 2024), with prompt caching in use. Once the chunks are enriched with context and embedded, the technique adds no per-query charge, unlike reranking, which costs roughly $0.002 per query. The method with this pay-at-ingestion profile is contextual embeddings.